`scheduler.claim_poll_interval` sets how often a self-hosted Claude Managed Agents server that has a free turn slot looks in the database for waiting work. It applies only when `store.backend` is `postgres`. The default interval is `1s`, and the shortest allowed is `50ms`. Its environment variable is `CMA_SCHEDULER__CLAIM_POLL_INTERVAL`.